Plain strings are the safe way to write message roles in PHP code that uses the Claude API SDK for version `2026-10-21`. In a message array, an enum case of `Role` under `'role'` continues to run but draws a PHPStan report, which this form avoids:

```php
$message = ['role' => 'user', 'content' => 'Hello, Claude'];
```

On message objects the rule is stricter. Changing role means building the target role's class, such as `AssistantMessageParam`, and handing a `Role` case to `withRole()` ends in a `TypeError` because that method takes nothing but the string.